Prompt caching in the Claude API works on time to first token (TTFT), the wait before output begins. Any call that reads the cache avoids reprocessing the prefix, the repeated opening of the prompt, so its TTFT drops. The saving rises with the part of the prompt that is cached. For a long prompt it can be large, while for a short one it can be too small to measure.